The `/ip-legal:invention-intake` skill, in the ip-legal plugin of Anthropic's claude-for-legal repository, is a triage step for invention disclosures. Under its guardrail "Respect the routing," the person who decides what to file is the attorney or agent responsible for patent prosecution. The skill's first-pass screen feeds that person and does not replace them, in line with the routing set in the company's practice profile.